**An SDK in a sandbox is looking for a refresh token**

In an agent sandbox for a Linked billing customer, the back end does the refreshing and the sandbox holds only an access token. An Anthropic SDK client that expects a refresh token and tries to refresh by itself doesn't fit this design. The SDK behaves that way when its `user_oauth` configuration profile names a client, so a correct sandbox profile reads `{"version": "1.0", "authentication": {"type": "user_oauth"}}`. The field to leave out is `client_id`. Linked billing is part of Claude Platform OAuth, a Beta Service.